**I'm fine in a terminal and have written code for a few years, but I know almost nothing about AI. Is Anthropic's Claude Code intro webinar going to be over my head?**

It should not be. "Claude Code in an Hour: A Developer's Intro" is an on-demand, hands-on Anthropic webinar built for developers in your position: people who are comfortable in a terminal and have some coding experience but are new to Claude Code, a tool for delegating coding work from the terminal. The webinar page states that no AI expertise is required. The one thing attendees are asked to bring is a codebase they care about, so choose a project that matters to you before you start watching.